**Q: I'm a solo developer and would like to fence in Claude Code, both locally and in CI, but I really don't want to build Docker images. Is there something lighter?**

Yes, look at Anthropic's sandbox-runtime, at github.com/anthropics/sandbox-runtime. It isolates the agent without containers by enforcing filesystem and network restrictions at the operating system level. Simplicity is its main draw: the proxy and the filesystem restrictions come built in, so you skip Docker configuration, container images, and networking setup. For many single-developer and CI/CD cases it raises the security bar significantly for very little effort, and it works for Agent SDK applications too. A deployment that requires stronger isolation is better served by containers or VMs.